**With thinking turned off on the Claude Messages API, what does the response look like? And I assume effort does nothing at that point?**

Effort still matters. With thinking off, it applies to the text that Claude writes and to the tool calls that it makes, so keep treating it as a live setting.

As for the response, on models that support the option, such as Claude Sonnet 5.5 and Claude Haiku 5.5, Claude begins its answer or its first tool call right away, with no up-front reasoning, and the response carries no reasoning blocks. One detail matters for parsing: Claude Sonnet 5.5 uses the value `"between_tools"`, and under it progress updates still arrive as thinking blocks. Under `"disabled"`, which Claude Haiku 5.5 accepts, the response has only text and tool calls.